**Sign-in to our self-hosted Claude Managed Agents console worked on localhost but fails over plain HTTP from another machine. Why?**

Over plain HTTP, console sign-in works only at `localhost` or `127.0.0.1`. At any other address, the console has to be served over HTTPS.

Put a proxy that terminates TLS in front of port 8400 on the self-hosted Claude Managed Agents server. People then reach the console at an HTTPS address such as `https://cma.example.com/`. Serving over HTTPS is one of three sign-in setup steps for an administrator. The other two are setting up single sign-on with the terminal login, and adding the console's address to that application in your identity provider.